The Updated Investment Thesis fills pages 6-7 of the DOCX earnings update report laid out by the earnings-analysis skill, part of the earnings-reviewer agent plugin in Anthropic's financial-services GitHub repository. Its main part is a Thesis Impact Assessment of 1-2 pages. Each key thesis pillar gets a ■ bullet that repeats the original thesis statement, a status of STRENGTHENED, UNCHANGED or WEAKENED, and 150-200 words of analysis citing specific evidence from the quarter's results.

```
■ **Thesis Pillar 1: [Original thesis statement]**

Status: [STRENGTHENED / UNCHANGED / WEAKENED]
```